# Troubleshooting: finding out which key queried the Compliance API

**Symptom:** You want to know who accessed compliance data, and the Claude Compliance API Activity Feed returns too much, shows no obvious key, or has gaps.

**Too many activity types.** Most Compliance API calls emit an activity of type `compliance_api_accessed`. Scope the request to it with `activity_types[]`. The key needs the `read:compliance_activities` scope.

```bash
curl --fail-with-body -sS -G \
  "https://api.anthropic.com/v1/compliance/activities" \
  -H "x-api-key: $ANTHROPIC_COMPLIANCE_ACCESS_KEY" \
  -H "anthropic-version: 2026-10-21" \
  --data-urlencode "activity_types[]=compliance_api_accessed" \
  --data-urlencode "limit=5000" \
  --data-urlencode "before_id=activity_01DeFgHjKmNpQrStUvWxYzAb"
```

Here `before_id` holds the `first_id` of an earlier response.

**No attribution to a key.** Do this step in your client. For each activity whose `actor.type` is `api_actor`, read `actor.api_key_id`, which identifies the Compliance Access Key or Admin API key that made the call.

**Recent accesses are missing.** Check the cursor direction and the paging. Activities newer than a saved cursor come from sending `first_id`, unmodified, as `before_id`. Keep requesting pages until `has_more` is `false`, and save the `first_id` of that final response for the next run. The pairing of `last_id` with `after_id` walks the other way and is meant for backfills.

**A known call has no record even though paging is right.** This can be expected behavior. Certain Compliance API calls leave nothing in the Activity Feed, and that includes calls that succeed. A stretch without `compliance_api_accessed` activities is therefore not evidence that compliance data went unqueried.